**Q: With the Claude memory tool, does the agent just dump everything it reads into storage? I'm picturing huge files.**

It didn't in the Claude Cookbook's context engineering demo. With the Claude API memory tool (`memory_20250818`), the model decides what to save and when as part of its tool-use loop, and your application executes the file operations. In Session 1 of that demo, the agent read four review documents (C. elegans, mouse, killifish and yeast) of about 27,000 tokens each. It then issued one memory `create` command, writing a single Markdown file, `/memories/aging_model_organisms_comparison.md`, of about 2,999 tokens. The file held comparative findings, not copies of the documents. That size comes from one recorded run, and in production your backend should still cap file sizes and total directory size.